**404 from the Claude Code managed settings endpoint, URL looks right**

I triple-checked the path `/v1/organizations/claude_code/managed_settings/rbac_groups/{rbac_group_id}`. Surely a 404 means I have a typo somewhere?

**Answer:** A correct URL can still return `404` here. The Claude Code Managed Settings API is a beta, and every request has to carry this header:

```
anthropic-beta: ce-claude-code-managed-settings-2026-10-06
```

Leave it off and the response is `404`. You get the same status when your organization hasn't been enabled for the beta. The API is also offered only to Claude Enterprise organizations. Check the header first, then confirm that your organization is on Claude Enterprise and enabled for this beta.